**Questions and answers on the frequency of progress updates**

*Which models do these answers cover?*
They cover the models that write progress updates as `thinking` blocks: Claude Fable 5.2, Mythos 5.2, Fable 5.1, Mythos 5.1, Fable 5, Opus 5.6, Opus 5.5, Sonnet 5.6 and Sonnet 5.5. Other models write such notes as `text` blocks. Progress updates are a beta feature of Claude Platform.

*Can users see what an agent is doing without reading its reasoning?*
Yes, and progress updates exist for that purpose. The application shows the short notes written between tool calls, and the reasoning stays hidden. With `display: "updates"` and the `thinking-display-updates-2026-08-18` beta, any `thinking` block with text is an update. On Claude Sonnet 5.5, `type: "between_tools"` gives the same result with no beta and no reasoning blocks.

*Will raising effort produce more notes?*
It does the opposite. These models write fewer updates when a request uses a higher effort level.

*Does a task with more tool calls get steadier commentary?*
No. Updates also thin out in long chains of tool calls, so an agent on Claude Opus 5.6 or any other listed model may make many calls in a row without a note.

*What can the agent loop do once the notes have stopped?*
It can follow the pattern "Reminding a quiet agent to send progress updates". The application keeps a tally of tool-calling steps that passed in silence, then asks Claude for an update through a turn-scoped system message.

*Is every remark between tool calls an update?*
Not on Claude Opus 5.6, Claude Sonnet 5.6 or Claude Sonnet 5.5. On those three models, notes longer than a sentence or two are progress updates, and shorter remarks remain `text` blocks.